The starting usage tier for a Claude API organization is assigned automatically. A usage tier is the level that sets an organization's spend limit (maximum monthly cost) and its rate limits (maximum requests and tokens per minute). The organization makes no selection when the first tier is set. That first assignment is also not permanent, since an organization can advance to a higher tier over time.